New hires at a hotel chain ask an onboarding bot about the staff handbook all day long. Each question re-encodes the same big PDF and ships it again in the request body.

A file that is large or reused belongs in the Files API. The handbook is uploaded a single time, and each later Messages API request to Claude names it by `file_id` as the source of a `document` block, so payloads stay small. The upload in Python:

```python
client = anthropic.Anthropic()
with open("handbook.pdf", "rb") as f:
    file_upload = client.files.upload(file=("handbook.pdf", f, "application/pdf"))
```

Platform support needs checking first. Amazon Bedrock, Amazon Bedrock (bedrock-runtime) and Claude Models on Google Cloud (Google managed) allow only base64 sources, and Microsoft Foundry requires a Hosted on Anthropic deployment for `file_id` sources. Large PDFs can also still fail after upload, in which case splitting helps.